`max_tokens` set too low is a silent pitfall of threshold compaction, the Claude Messages API beta that summarizes older context at a token threshold. The request's limit applies to the summary as well, so the summary can be cut off or missing, and the API returns no error when that happens. Java and PHP call the parameter `maxTokens`; C# and Go call it `MaxTokens`.